Running sessions on your own infrastructure instead of in a cloud sandbox is possible in Claude Managed Agents on the Claude Platform: the choice between a self-hosted sandbox and a cloud one is made by the environment. For recurring runs on a cron schedule, the feature to use is a scheduled deployment. The combination of model, system prompt, tools, MCP servers, and skills makes up the definition of the agent itself.